An MCP client that handles a multi round-trip request (MRTR) exchange and then an asynchronous task can skip any cross-checking of keys between the two, even though both flows use the same field names. Their state is separate. SEP-2663 (Model Context Protocol Tasks Extension, created 2026-04-27, Final and retained as a historical design record) scopes key uniqueness for task `inputRequests` to the task's lifetime, leaving the earlier MRTR phase's keys outside that scope.